**Our deploy script edits an existing Claude Managed Agents agent, and we sometimes pass `tools` per session. Do bad web tool settings slip through on those paths?**

They don't. Claude Managed Agents validates the `web_search` and `web_fetch` settings in the agent toolset, such as the `allowed_domains` and `blocked_domains` lists, on four kinds of request: agent create, agent update, session create with `tools`, and session update with `tools`. A format or limit violation on any of them fails with HTTP 400 and the error type `invalid_request_error`, so your script can handle all four paths the same way.

One later check exists too. A session re-examines the configuration when it first initializes the tool, and a previously accepted setting that has become invalid produces a `session.error` event.